**A teammate left Argo CD automated sync off and `setup.skip` at `false` after correcting our Claude Enterprise MCP tunnel's domain. Are those meant to stay that way?**

No, both are temporary. When the correction of a domain or ID begins, automated sync is turned off because it would deploy each edit immediately. At the same point, the current `setup.skip` value is recorded and then set to `false`.

The last step of the procedure reverses those changes. Once the correct value is deployed and the unused credentials are revoked, set `setup.skip` back to the value that your teammate recorded and turn automated sync on again. With a research preview tunnel, the procedure applies only on release 3.0.0 or later.